Claude Platform on AWS supports mid-conversation system messages, which are system instructions added partway through a conversation, on these models: Claude Fable 5.2, Claude Fable 5.1, Claude Fable 5, Claude Opus 5.6, Claude Opus 5.5, Claude Opus 5, Claude Opus 4.8, Claude Sonnet 5.6, Claude Sonnet 5.5 and Claude Haiku 5.5. The list holds for the Messages API and for Managed Agents. It contains no Claude Mythos model.